`source` on an Agent Skill is an object in the Claude Skills API when the `skills-2025-10-02` beta header is not sent, for example `{"type": "custom"}`; the example catalog value is `"anthropic_example"`. With the header, `source` is a plain string, either `"custom"` or `"anthropic"`. The version object changes as well: the beta's `directory` field, always equal to the Skill `name`, is absent from the current shape.